**Anthropic holds one shared value** is a checkbox that the developer portal offers for each request header on a Claude connector listing. Selecting it lets the developer enter a single value that every organization uses. With the box unchecked, each person who adds the connector enters their own value. The checkbox can't be selected on a listing with a URL pattern, where each customer enters a server URL matching a regular expression. Anthropic never supplies header values: they come from the developer or from the people adding the connector.